Read AI is an AI meeting notetaker and meeting intelligence platform. It appears in the Claude marketplace under the title "Read AI – AI Meeting Notes, Transcripts & Summaries", with the tagline "Meeting notes, transcripts & action items in Claude". The integration brings four kinds of meeting material directly into Claude: meeting notes, transcripts, summaries and action items.